**Four misconceptions about finishing an MCP tunnel install in Claude Enterprise**

**"`relay authenticated` means that the tunnel works."** On Docker Compose, this command searches the tunnel client's log:

```bash
docker compose logs tunnel-client | grep -E "relay authenticated|at capacity"
```

A `relay authenticated` line shows that Anthropic accepted the connect token, the credential that the tunnel client presents. A healthy result lists your route names on those lines and contains no `at capacity` line. The domain and certificate remain unproven until a tool call goes through the tunnel.

**"An unknown CA should be treated as an attack at once."** A certificate authority (CA) under **Certificates** on the tunnel's page that nobody accounts for may be an old CA that an install still serves. The procedure for revoking an unused certificate, done with an Owner, rules that out first.

**"Revoking an unexplained CA closes the matter."** If the CA remains unexplained after that check, the response for a compromised MCP tunnel is also required, whether or not the Owner has revoked the CA.

**"Every tunneled server is added with the same connector steps."** The standard steps leave **Tunnel OAuth configuration** off. When the OAuth authorization server sits inside your network or its source-IP allowlist blocks Anthropic, two cases use a different procedure. If the tunnel has no route to that authorization server, you set up OAuth sign-in through the tunnel. If it has a route and no split metadata, you set the Tunnel OAuth configuration.